"Confirm Cleanup + Upgrade Posture" is the fifth check in the Meeting SDK Android runbook of the partner-built Zoom plugin for Claude. It tells developers to leave the meeting and release SDK resources cleanly, and to remove listeners and subscriptions during component or app teardown. For upgrades, it says to re-check quarterly version enforcement windows before release updates.